Sign-in to Claude Desktop fails in Yuki's test lab at a robotics maker. The company's authorization server rejects `offline_access` as an unknown scope, although Yuki never listed it.

Claude Desktop on third-party (3P) added it. In the `inferenceIdpOidc` object (since version 2.7032.0), the boolean `appendOfflineAccess` defaults to true. In access-token mode, where `bearerTokenType` is `access_token`, it adds `offline_access` to the scopes so the identity provider returns a refresh token for silent refresh.

An authorization server that rejects the scope as unknown is the only reason to turn the setting off. Yuki does so, then adds the server's own refresh-token scope to `scopes`:

```json
{
  "inferenceIdpOidc": {
    "clientId": "<client-id>",
    "issuer": "https://<issuer>",
    "bearerTokenType": "access_token",
    "appendOfflineAccess": false,
    "scopes": "<api-scope> <refresh-token-scope>"
  }
}
```